Switching off a single tool, such as `web_search`, in a Claude Managed Agents agent means naming it. Choosing the permission policy requires no tool name at all. The toolset `agent_toolset_20260401` keeps these two settings in different places. The named, per-tool settings are elements of the `configs` array, while the policy, here `auto`, belongs in `default_config`. The Ruby value below is what the `tools:` keyword of `client.beta.agents.create` receives.

```ruby
tools = [{
  type: "agent_toolset_20260401",
  configs: [
    {name: "web_search", enabled: false},  # per tool, by name
    {name: "web_fetch", enabled: false}
  ],
  default_config: {permission_policy: {type: "auto"}}
}]
```